A `catch` clause around a Claude API call in C# has to name an exception type, and Anthropic's official C# SDK supplies several, including the three used below. To resolve those names, the file needs the namespace that holds the SDK's exception types. That namespace is `Anthropic.Exceptions`.

```csharp
using Anthropic.Exceptions;

try
{
    // Claude API call
}
catch (AnthropicRateLimitException) { }
catch (Anthropic5xxException) { }
catch (AnthropicApiException) { }
```